**I'm new to Claude Managed Agents. I see `agent.thinking` events in my session's stream even though I never turned thinking on, and there's no reasoning text in them. Is something misconfigured?**

Nothing is wrong, and both observations match how the product works. Extended thinking is on by default in Managed Agents sessions, which explains why the events appear without any setup from you.

The lack of text is also expected. An `agent.thinking` event signals thinking progress and carries no thinking content. You can use it to drive a progress indicator, such as a "thinking" label in your interface, but code that tries to pull reasoning text out of these events has nothing to read. Treat them as a sign that thinking is progressing and no more than that.